A paragraph that reads like speech can mean two things in a video brief: lines for the character to say aloud, with audio on and the dialogue matched to the text, or direction only. Claude resolves this by asking the user one time which is intended. No question is needed when the user is requesting a regeneration and the intent is already obvious. This ask-once step is part of how the QuickDesign skill handles scripts before building a video prompt.